Attachments and images in MindMeister are handled by two separate groups of tools. For attachments, an AI assistant has `mm_attachments_upload`, `mm_attachments_list` and `mm_attachments_delete`. For images it has one more operation, with `mm_images_update` alongside `mm_images_upload`, `mm_images_list` and `mm_images_delete`. These seven tools are part of the MindMeister MCP server listed in the Claude marketplace.